A link in mrkdwn, Slack's own markup syntax, puts the URL and the display text inside angle brackets with a pipe between them:

```
<url|display text>
```

The `slack-messaging` skill, part of the partner-built Slack plugin in anthropics/knowledge-work-plugins, lists the Markdown form `[text](url)` as a common mistake and says not to use it for links in Slack messages.